# Onboarding memo: body fields and headers enter `ant` by separate routes

Welcome aboard. When you call the Claude API with the `ant` CLI, first ask whether a value belongs in the request body or in an HTTP header, because the two are supplied differently.

Short body values go in flags. A scalar field has its own flag, and a brief structured field takes either strict JSON or relaxed YAML-like text with bare keys and optional quotes around strings. Repeatable flags such as `--tool` and `--event` append one array element each time they appear.

Your own headers go in the `ANTHROPIC_CUSTOM_HEADERS` environment variable, written as `Name: value` with one header to a line. The usual motive is a proxy or gateway that insists on a particular header. Update to the latest version of `ant` before relying on the variable.

This command uses both routes to create a session, which is a beta resource:

```bash
ANTHROPIC_CUSTOM_HEADERS="X-Team: docs
X-Environment: staging" ant --debug beta:sessions create \
  --agent '{type: agent, id: agent_011CYm1BLqPXpQRk5khsSXrs, version: 1}' \
  --environment-id env_01595EKxaaTTGwwY3kyXdtbs \
  --title "CLI docs test session"
```

`--agent` is structured, while `--environment-id` and `--title` are scalars. `--debug` writes the request and response, headers and body included, to stderr, which lets you check what was sent. You don't add `anthropic-beta` yourself, since `beta:` commands send it automatically.

Two limits apply to the variable. If you export it, Claude Code, SDK-based programs and anything else in the same terminal that reads it will send your headers too. On Claude Models on Google Cloud (Anthropic managed), the CLI ignores it, so custom headers aren't an option on that platform.